The approval flow for Linked billing, a Claude API beta that lets a customer's Claude organization pay for an app's usage, runs on `auth.claude.com` in a fixed order:

1. **Select an organization**: choose the Claude organization to link.
2. **How it works**: read how billing works.
3. **Set a monthly spend limit**: enter a cap or continue without one.
4. The last screen: review what the app can do, cap included, and click **Link and authorize**.

Step 1 is skipped for a person with only one Claude Platform organization. Every screen shows the app's name and a **Cancel** button.